**Decision guide: which Claude Tag resource to call from TypeScript**

Claude Tag is administered in the Anthropic TypeScript SDK through the beta namespace `client.beta.organization.claudeTag`. Its resources `slackChannels`, `slackWorkspaces` and `bundles` all map to paths under `/v1/organizations/claude_tag/`, but they support different operations.

**If the task concerns a Slack channel, use `slackChannels`.** It has all five operations. `create({ ...params })` and `list({ ...params })` are POST and GET on /v1/organizations/claude_tag/slack_channels. `retrieve(id, ...)`, `update(id, ...)` and `delete(id, ...)` are GET, POST and DELETE on /v1/organizations/claude_tag/slack_channels/{id}. Expect `BetaClaudeTagSlackChannel` from `create`, `retrieve` and `update`, `BetaClaudeTagSlackChannelsPageCursor` from `list`, and `BetaClaudeTagDeletedSlackChannel` from `delete`.

**If the task concerns a Slack workspace, use `slackWorkspaces`, and plan only on reading and changing.** `list({ ...params })` is GET /v1/organizations/claude_tag/slack_workspaces and returns `BetaClaudeTagSlackWorkspacesPageCursor`. `retrieve(id, ...)` and `update(id, ...)` are GET and POST on /v1/organizations/claude_tag/slack_workspaces/{id} and return `BetaClaudeTagSlackWorkspace`. Workspaces have no `create` and no `delete`.

**If the task concerns a bundle, use `bundles`, which can create but not delete.** `create({ ...params })` is POST /v1/organizations/claude_tag/bundles, and `list({ ...params })` is GET on that path. `retrieve(bundleID, ...)` and `update(bundleID, ...)` are GET and POST on /v1/organizations/claude_tag/bundles/{bundle_id}. The list comes back as `BetaClaudeTagBundlesPageCursor`, and the other three calls return `BetaClaudeTagBundle`.

| Resource | create | retrieve | update | list | delete |
|---|---|---|---|---|---|
| `slackChannels` | yes | yes | yes | yes | yes |
| `slackWorkspaces` | no | yes | yes | yes | no |
| `bundles` | yes | yes | yes | yes | no |